**Claude Code is running shell commands in plan mode without asking me. Who's approving them?**

Most likely the auto mode classifier, a model that reviews actions instead of you. When auto mode is available to your session and the `useAutoModeDuringPlan` setting is on, which is its default, the classifier reviews planning-time shell commands rather than prompting you. Some critical-path removals are excluded from that review.

One case ranks ahead of this: an interactive terminal session with bypass permissions available, where planning commands can run with neither classifier nor prompt. Also, from February 16, 2027, permission prompts can take the place of the classifier's review in some sessions on Claude Code v2.1.348 or later.